Under the heading "See what your agents do," Anthropic's webinar "How Anthropic secures its agents" gives two recommendations for visibility. Every agent action should be sent to the organization's SIEM, its security information and event management system. Unusual agent behavior should then be treated as insider risk, the category of risk that comes from those who already have access. The webinar was scheduled for January 20, 2027.